**Tool call hangs forever. Self-hosted Claude Managed Agents, Docker Compose. Where do I look?**

Two causes are documented, and both involve the workers, which run each session's sandbox container. Either no worker is polling the environment at all, or the workers are up and all 10 of them already belong to other sessions. One command checks each case:

```bash
docker compose logs sandbox
docker ps --filter label=cma-server.sandbox
```

The first prints the workers' log, where a worker that couldn't reach the Docker daemon's socket leaves a message naming `CMA_DOCKER_SOCKET`. The second lists the sandbox containers. A list of 10 means that the pool is full and your session is waiting its turn, so archive the sessions that you don't use.